**Predict the outcome: four EFS scenarios**

Each scenario takes place in a Claude Platform organization that has access to Enterprise Frontier Safeguards (EFS), which is in beta. The organization uses **Policy for new workspaces**, the organization-wide rule for how new workspaces are configured. Predict the result before reading it.

**1. The policy names bucket A. A developer tries to create a workspace with bucket B.**
Anthropic refuses the request because it breaks the policy. A request to change a workspace is refused on the same grounds when it breaks the policy.

**2. An administrator saves a policy at noon. Twelve workspaces were created last year.**
All twelve keep their current settings. To put one of them on EFS, the administrator selects that workspace on the Claude Console's Data retention page and turns EFS on for it. The Default Workspace is not eligible.

**3. The policy requires customer-owned storage, and the bucket will be added next week.**
No one in the organization can create a workspace that keeps Sealed Safety Data, the encrypted prompts, responses and model reasoning that Anthropic stores. The bucket should have been added first, and the same order holds for registering a key.

**4. A new workspace is pointed at a bucket that another workspace already writes to. Fresh objects show up under `safeguards-data/slab/`.**
Nothing is confirmed. Objects under `slab/` or `safeguards-data/slab/` appear once a bucket selection takes effect, but here the other workspace could have produced them. The team asks its Anthropic account team before sending real traffic.